Elena coordinates volunteers at a food bank and knows her sign-up data well. The board members who will see her chart do not. Her usual habit is to make a chart and then rewrite the labels by hand so that outsiders can follow it.

When she charts a CSV in conversation in the Claude app, she can say up front who will be looking. Naming the audience in the prompt, for example "for a committee", shapes how much the chart's labels assume. Elena uploads the file on web or desktop at claude.ai, asks for a correlation matrix (a grid of how each pair of variables relates), and ends with a sentence such as "I'm presenting this to our board."

The audience line affects labeling. To get Claude's read of the patterns as well, she adds a separate line: "flag anything that surprises you."